The Security page of the Claude Console (`platform.claude.com/settings/security`) is where an organization admin can turn off API key creation. It has two settings for this. **Allow creating new API keys** applies to the whole organization. **Allow creating new API keys in default workspace** is narrower and applies only to keys scoped to the default workspace.